**Q: We have automated jobs that run Claude Code with an API key, and they now fail with "Your organization has disabled API key authentication". Signing in with claude.ai isn't what I want for these. What are my options?**

Talk to your organization admin and ask them to re-enable API key authentication in the Console. The error, which Claude Code shows from v2.1.169 onward, appears because an admin of your Console organization turned that authentication method off, so the API rejects the key your jobs send. The hints in the message steer you toward a claude.ai sign-in. When automation really needs a key, the route is the admin switching the option back on in the Console.